Claude surveys, the short in-product questionnaires that admins send to users about how they use Claude, are available in beta for Enterprise plans. One exception applies during the beta: an organization that uses customer-managed encryption keys (CMEK) can't use surveys. CMEK protections for the feature are described as coming soon, and while surveys remain in beta, CMEK customers cannot run them.